`version`, as reported on a Claude Managed Agents agent, is a sequential integer that identifies one immutable state of the agent's configuration. Numbering starts at 1. Each call to the update endpoint, `POST /v1/agents/{id}`, that actually changes the agent creates a new version with the next number. A call that changes nothing creates none and returns the current version. Past versions cannot be edited, because the agent's history is append-only.